# How to open a Claude Code tab in VS Code from your shell

The Claude Code VS Code extension answers to a URL, `vscode://anthropic.claude-code/open`, that a shell alias or a script can use to bring up a Claude Code tab. The tab appears in whichever VS Code window has focus. If VS Code isn't running at that moment, it starts first.

**1. Pick the command for your shell.**

macOS:

```bash
open "vscode://anthropic.claude-code/open"
```

Linux:

```bash
xdg-open "vscode://anthropic.claude-code/open"
```

Windows PowerShell:

```powershell
Start-Process "vscode://anthropic.claude-code/open"
```

Windows CMD:

```cmd
start "" "vscode://anthropic.claude-code/open"
```

**2. Add starting text if you want it.** The optional `prompt` query parameter carries text for the prompt box, and that text must be URL-encoded. A space, for example, is written as `%20`. This URL opens a tab with "review my changes" waiting in the box:

```text
vscode://anthropic.claude-code/open?prompt=review%20my%20changes
```

**3. Wrap it in an alias.** On macOS, the two pieces combine like this:

```bash
alias ccreview='open "vscode://anthropic.claude-code/open?prompt=review%20my%20changes"'
```

On Linux, the same alias works with `xdg-open` in place of `open`.

**4. Send the prompt yourself.** Running the alias fills the prompt box and stops there. The extension does not submit pre-filled text automatically, so you submit it from the tab once it has opened in VS Code.